A paralegal supporting an acquisition has material in several forms. Some of it sits in documents filed in folders, and the team's running review of the target company is kept separately. He asks whether Claude can reach all of it or only the documents. His team works in HighQ, and the HighQ plugin on the Claude marketplace retrieves data from three kinds of HighQ content: files, folders and iSheets. The plugin's listing names the sort of material it has in mind: a matter tracker, a due diligence review, client documentation or a contract register. His due diligence review is one of those named examples, so wherever it lives among the files, folders and iSheets in HighQ, it falls within what the plugin is described as retrieving for Claude.